The temperature parameter governs the amount of randomness in the predictions a language model makes as it generates text. A model can simply select its most likely prediction, and changing the temperature gives a user a way to encourage something else: rare words, uncommon choices, and surprising sequences. The concept is general to language models and is not unique to Claude.